Writing a detailed, multi-paragraph task for a background session, Hiro keeps sending it early by hitting `Enter`, and once wiped a whole draft by accident. He now drafts in another window and pastes.

The dispatch input in Claude Code's agent view, the prompt box at the bottom of the research-preview screen opened with `claude agents`, has editing keys for this. `Shift+Enter` or `Ctrl+J` inserts a newline. For longer drafts, `Ctrl+G` opens the prompt in the editor set in `$VISUAL` or `$EDITOR`.

A wiped draft is recoverable: `Ctrl+Y` restores the text he last cleared, or removed with `Ctrl+K`, `Ctrl+U`, or `Ctrl+W`. That text is gone once agent view exits, so he has to restore it before leaving.

If he wants to see which subagents are available before writing, `Tab` on an empty input browses all of them. With text present, `Tab` applies the highlighted suggestion.